The nda-review skill, part of the commercial-legal plugin in Anthropic's claude-for-legal repository, does not make the call on YELLOW items, the one or two specific points in an NDA that need a lawyer's eyes. It surfaces them for a human. The skill also states no position on any NDA term. Positions live in the team's configuration file, `~/.claude/plugins/config/claude-for-legal/commercial-legal/CLAUDE.md`.